**Troubleshooting: unexpected results from embedding-based Claude tool search**

These checks apply to Python code based on the Claude Cookbook recipe "Tool search with embeddings", where tool definitions in `TOOL_LIBRARY` are embedded with SentenceTransformer's all-MiniLM-L6-v2 and searched by meaning.

```python
tool_texts = [tool_to_text(tool) for tool in TOOL_LIBRARY]
tool_embeddings = embedding_model.encode(tool_texts, convert_to_numpy=True)

def search_tools(query: str, top_k: int = 5) -> list[dict[str, Any]]:
    query_embedding = embedding_model.encode(query, convert_to_numpy=True)
    similarities = np.dot(tool_embeddings, query_embedding)
    top_indices = np.argsort(similarities)[-top_k:][::-1]
    results = []
    for idx in top_indices:
        results.append({"tool": TOOL_LIBRARY[idx], "similarity_score": float(similarities[idx])})
    return results
```

**Five tools come back when fewer were wanted.** The default for `top_k`, the number of top tools returned, is 5. Pass a value such as `top_k=3`. The other argument, `query`, is a natural-language description of the tool needed.

**A tool ranks lower than expected.** Print the text that was embedded. `tool_to_text` converts a definition into readable lines, and for `get_weather` it yields:

```
Tool: get_weather
Description: Get the current weather in a given location
Parameters: location (string): The city and state, e.g. San Francisco, CA, unit (string): The unit of temperature
```

Similar meanings give vectors that sit close together, so the ranking depends on what this text says.

**The code uses `np.dot`, yet the measure is cosine similarity.** This is correct here. Closeness between vectors is scored with cosine similarity, and all-MiniLM-L6-v2 returns normalized embeddings by default, which makes the dot product equal to it. The equality depends on that normalization.

**A newly added tool never appears.** All tools are encoded in one batch, one row each. Rerun the first two lines after changing `TOOL_LIBRARY`.